**Safety assessment committee: primary role**

The safety assessment committee's primary role, per the FDA Draft Guidance for Industry "Safety Assessment for IND Safety Reporting," should be "to review important safety information on a regular basis, with additional reviews as needed," and then to make a recommendation to the sponsor. That recommendation is meant to help the sponsor determine whether an event or group of events meets the criteria for Investigational New Drug (IND) safety reporting. The clinical-trial-protocol skill in Anthropic's anthropics/healthcare repository reproduces this wording in a footnote of its clinical trial protocol template.